**Q: I believed `rewindFiles()` always needs a session ID as well as the checkpoint UUID. Is that so?**

No, capturing the session ID (`message.session_id`) is optional for file checkpointing in the Claude Agent SDK. What decides it is when you rewind. To rewind later, after the response stream has completed, you need the session ID because you resume that session in order to make the call. If you call `rewindFiles()` (or `rewind_files()` in Python) right away, while you're still processing messages from the stream, skip it. In both cases you pass the checkpoint UUID, which is the UUID of the user message for a prompt that started a turn.